A session that opened in March and ran again after an April upgrade is causing an argument at a screenwriting-feedback service. One engineer says that its working files are safe during the rollback of self-hosted Claude Managed Agents. Another disagrees.

The answer depends on the operation. In a database restore, the sessions at risk of losing their `/workspace` files are those created since the backup. A session created before the backup is outside that group. In a redeploy of release 0.16.x or earlier, the group is different: every session that ran after the upgrade is at risk, whenever it was created, so the March session qualifies.

For each at-risk session with files worth keeping, save them to a separate `.tar` file. In a restore, do so before starting the sandboxes, which deletes the newer sessions' files permanently, even with idle cleanup off.